**Q: The resource count in my first Terraform plan for Anthropic's Google Cloud bucket file isn't 42. Close enough to approve?**

Answer `no`. On the first `terraform apply` of `customer-bucket-setup-gcs.tf`, the file that builds your bucket for customer-owned storage in Enterprise Frontier Safeguards (beta), you should type `yes` at `Enter a value:` only when the plan shows this line:

```
Plan: 42 to add, 0 to change, 0 to destroy.
```

With any other numbers, decline, then download the file from the Claude Console again so that it replaces the old copy. Rerun both commands, `terraform init` and `terraform apply` with its `-var` values, and compare the plan once more. Should it still differ after the fresh download, contact your Anthropic account team.